A logistics company's route-assistant team wants its build server to run `terraform apply` unattended, using the identity token the job can already obtain.

Workload Identity Federation does this for the Anthropic Terraform provider on the Claude API. It lets an automated workload authenticate with its identity token, and the setup has four steps:

1. Set up federation by creating a service account, an issuer and a rule.
2. Inside the job, save the workload's identity token to a file. Where the token comes from depends on the identity provider.
3. Write a federation profile that names the rule, the service account, the organization and the token file. Save it as `configs/<name>.json` in the configuration directory.
4. Set the `ANTHROPIC_PROFILE` environment variable to `<name>`.

If the team saves its profile as `configs/routes-ci.json`, the job needs this line:

```bash
export ANTHROPIC_PROFILE=routes-ci
```